**Q:** The reply from my `pptx` Agent Skill request says the deck is finished, but I can't find a "skill result" block in the Go types. How do I get the actual file?

**A:** Look at the code execution result blocks. A file made by an Agent Skill is retrieved in the Anthropic Go SDK the same way as any other code execution file. Gather the `FileID` values, then hand each one to `client.Files.Download`.

```go
var fileIDs []string
for _, block := range response.Content {
    switch b := block.AsAny().(type) {
    case anthropic.BashCodeExecutionToolResultBlock:
        if b.Content.Type == "bash_code_execution_result" {
            for _, output := range b.Content.Content {
                fileIDs = append(fileIDs, output.FileID)
            }
        }
    case anthropic.CodeExecutionToolResultBlock:
        for _, output := range b.Content.Content {
            fileIDs = append(fileIDs, output.FileID)
        }
    }
}
```

For each id, `client.Files.Download(ctx, id, anthropic.FileDownloadParams{})` returns an `*http.Response` whose `Body` holds the file's bytes.